A logistics startup has two API accounts running identical code on Claude Opus 5.5. The code summarizes and replaces older turns on the client side. The account opened in March 2026 works, while the one opened in September 2026 returns errors.

Account age explains the difference. Preserved thinking is the Messages API check that rejects a request when the system prompt, tools, or messages before a thinking block (Claude's encrypted reasoning) were changed. On Claude Fable 5.1, Claude Opus 5.5, Claude Sonnet 5.5, and Claude Haiku 5.5, it applies only to accounts created on or after August 31, 2026 (00:00 UTC). Earlier accounts are exempt on those four models, though not on Claude Fable 5.2 or Claude Mythos 5.2.

Compaction (beta) replaces client-side summarizing. It condenses older turns and keeps the most recent turns word for word.